# Decision guide: the Agent Battle bot won't come up

Agent Battle is a workshop demo in the anthropics/cwc-workshops repository in which a cloud agent built on Claude Managed Agents controls a Minecraft bot on the participant's machine. When `./setup.sh` stops on a bot problem, the playbook in the `/cwc-setup` Claude Code command sorts it by the message printed.

**Did the message say `npm install (bot) failed`?** The playbook suspects a corporate npm registry. Clear out the bot's installed packages and lock file, install from the public registry, and then run `./setup.sh` again:

```bash
(cd bot && rm -rf node_modules package-lock.json && npm install --registry=https://registry.npmjs.org)
```

**Did it say `bot failed — see /tmp/mc-bot.log`?** Read that log, where one of two errors usually appears. `Cannot find module` indicates that the npm install did not complete. `ECONNREFUSED` indicates that the server had not come up yet, so wait 10 seconds and re-run.

**Did it say `bot did not register with the relay`?** The bot connects outbound to the event server, and the cloud agent reaches it over that connection. Open the same log, `/tmp/mc-bot.log`, and search for lines tagged `[relay]`. Next, confirm from the participant's own machine that `curl $EVENT_URL/api/config` works, where `EVENT_URL` is the event server address taken from `.env.event`. A healthy event server combined with WebSockets that can't connect suggests the venue network may be blocking them. The playbook's instruction for that case is to escalate to the facilitator.